**Append-only integration or `"error"`**

An append-only integration and the `prefix_mismatch_behavior` setting are the two ways to get one prefix check result on every Claude API request to a model with preserved thinking, such as Claude Opus 5.5. Append-only code returns assistant turns exactly as received, sends the same `system` and `tools`, and adds updates at the end, so it causes no failures. Alternatively, `"error"` on every request makes each failure a catchable 400 error. The setting needs the beta header `thinking-binding-controls-2026-08-01`. As a Python `thinking` argument:

```python
thinking={
    "type": "adaptive",
    "block_binding": {"prefix_mismatch_behavior": "error"},
}
```